Getting a PNG picture of a single-cell map or a gene expression view out of Claude Science means using the download icon located within the viewer itself. For the data file behind the view, the icon to select sits at the top of the panel instead. Before sharing either the whole Claude chat or one result, a user should review the files, since sample names and gene levels are included in them.